**I record my videos in Tella and I heard there's some way to get Claude to help edit them. Is that a real thing, and what does it actually hook up?**

Yes, it is real. Tella is listed as a plugin in the Claude marketplace at claude.com/marketplace/plugins/tella, and its stated purpose is editing your Tella videos with Claude. The plugin does two things. It connects the Tella MCP server, and it adds a set of skills for video work, such as removing mistakes and making auto cuts. The listing sums up the plugin's purpose in one line: "Edit your Tella videos with Claude."